The reports dashboard in the Canopy build plan, from Anthropic's archived repository anthropics/riv2025-long-horizon-coding-agent-demo, specifies a burndown chart and a velocity chart for the JIRA-like Canopy app. The burndown chart puts sprint days on the X-axis and story points remaining on the Y-axis, with a gray dashed ideal line, an actual line in the accent color, and scope changes indicated. The velocity chart is a bar chart of the last 5–10 sprints that compares committed with completed story points and draws an average velocity line.